**Q: Does every upgrade rollback of self-hosted Claude Managed Agents include restoring the database?**

The restore is called for in a specific case: you roll back an upgrade, and the old release refuses the migrated database. That refusal is the trigger.

A restore replaces the deployment's database with a backup and starts the release that the backup came from. It comes at a price, because everything that clients have written since the backup started is discarded. For that reason, find out whether the old release actually refuses the migrated database before you plan on restoring. Restoring without changing releases is also possible, and it loses client writes in the same way.